**What goes in and what comes out: token limits on Claude Mythos 5 and Claude Haiku 5.5**

Claude's limits are counted in tokens, while people tend to measure documents in words or characters. The conversion depends on the tokenizer, the component that splits text into tokens. On the current tokenizer, introduced with Claude Opus 4.7, one million tokens corresponds to roughly 555k words, or 2.5M Unicode characters. Models older than Claude Opus 4.7 fit about 750k words into the same million, so word-count rules of thumb from those models overstate how much text fits today.

Claude Mythos 5, available to verified organizations only, has a context window of 1M tokens. It reads text and images and writes text, up to 128K tokens per response on the synchronous Messages API. Claude Haiku 5.5 has the same two limits at a very different price: from $0.10 per million input tokens and $0.50 per million output tokens, against $10 and $50. Claude Haiku 5.5 uses adaptive thinking, defaults to effort `medium` on the Claude API, and has a reliable knowledge cutoff of June 2026.

The two models part ways on very long outputs. A beta header, `output-300k-2026-03-24`, lifts the ceiling to as many as 300k output tokens on the Message Batches API. It covers these models:

- Haiku: 5.5
- Sonnet: 4.6, 5 and 5.5
- Opus: 4.6, 4.7, 4.8, 5 and 5.5

A batch job that needs a single 200k-token response can therefore be planned on Claude Haiku 5.5 with the header. Claude Mythos 5 is not among the listed models.